In the secrets vault of a wind-farm maintenance firm, a developer finds an entry that begins `sk-ant-admin01-`. She is writing a script that lists recent Claude events for the weekly team meeting and assumes she must request a different credential.

The script needs the Compliance API Activity Feed, which accepts two key types. A Compliance Access Key starts with `sk-ant-api01-`, and an Admin API key starts with `sk-ant-admin01-`. The vault entry is therefore an Admin API key, a type that can call the feed.

The prefix identifies the type, but the scope is the requirement: either key must carry `read:compliance_activities`. Each key type carries that scope under its own conditions, so she confirms the scope on this key before building on it. The key then goes in the `x-api-key` header of `GET https://api.anthropic.com/v1/compliance/activities`.